**Q: For a macOS Zoom Meeting SDK build, I assumed I only need the SDK key and the secret is optional. Is that right? And where do I get them?**

That assumption is mistaken. The macOS Meeting SDK reference in the Zoom plugin for Claude, part of Anthropic's knowledge-work-plugins repository, marks both values as required. `ZOOM_SDK_KEY` is the SDK signing identity, and `ZOOM_SDK_SECRET` is the server-side signing secret.

You will find the two in the same place: open Zoom Marketplace, go to your Meeting SDK app, and look under App Credentials. The reference writes that path as Zoom Marketplace -> Meeting SDK app -> App Credentials.